A tech lead named Tomasz wants the findings about his logistics company's agents kept in one consistent place in the repository, without having to read a spreadsheet himself.

The audit step of Anthropic's single-agent-loop-kit has Claude copy `templates/inventory.tsv` from the skill's folder to `single-loop/inventory.tsv` in the repo and add one row per agent. Each cell stays on one line, and items inside a cell are separated by semicolons. The columns are `agent`, `owner`, `prompt`, `tools`, `invoked_by`, `returns`, `talks_to_user`, `context_read`, `traffic`, `chains_with`, `evals`, `verdict`, `evidence` and `confidence`.

Tomasz does not need to open it. The inventory is the backing record, and the person reads the plan, a separate document written during the same step.